A father of two skims past the return figures every quarter. What he cares about is whether college and retirement are on track, what he has to do next, and when he will sit down with his planner again.

The client-report skill in Anthropic's anthropics/financial-services repository has a step for those questions, called planning notes. It is the seventh of eight steps and covers four things: progress toward financial goals (retirement, education and so on), any plan changes or recommendations, upcoming action items, and the next review date.

In the report structure the planning notes take one page, just ahead of the disclosures and disclaimers. His planner still has to review that page. The repository's README says that its agents draft work product for a qualified professional, do not make investment recommendations, and stage every output for human sign-off.